Each call from a classroom quiz generator includes `stop_sequences` to end output after ten questions, along with a remaining task budget. Copying those settings onto a summarizing call gets it rejected by the Claude API.

On-demand compaction (beta `compact-2026-09-04`, `"compaction": {"type": "summarize"}`) refuses a compaction request that carries any of these:

- `output_config.format`
- `stop_sequences`
- a `tool_choice` of type `any` or `tool`

The generator removes them from the compaction request while keeping the conversation's model, `system`, `tools` and `thinking` settings.

The budget field has a wider restriction. `output_config.task_budget.remaining` returns a 400 on the compaction request and also on every request that carries the `compaction` block. Because the block stays first on all later requests, the generator must stop sending that field for the conversation once it adopts the block, and not only on the summarizing call.